The final effort re-sample acts as insurance in a cost-reduction search for a Claude app. The winning prompt was selected at an earlier effort point, and the direct interaction between prompt and effort is unmeasured. A prompt tuned under rich thinking may therefore fail to hold at lower effort. By re-sampling effort and confirming model, prompt and effort jointly, this last run tests whether the combination about to be adopted really performs.